The placeholder in `cargo add anthropic --features <feature>` stands for the name of a Cargo feature, an optional piece of the Anthropic Rust SDK (beta). Running the command turns that piece on. Four of the names it accepts are `admin` for the Admin API, `schemars` for JSON schemas derived from your types, `test-util` for a mock client, and `native-tls` for the system's TLS library in place of rustls. Filled in with `schemars`, it reads:

```bash
cargo add anthropic --features schemars
```